**Q: I'm new to the litigation-legal plugin in claude-for-legal. My draft hold notice has a warning at the bottom of the chat preview about attorney review. Will our employees see that?**

They will not. That closing note is the legal-hold skill's "send gate". The skill tells Claude to append it to the in-chat preview, and it is stripped before the notice goes to custodians, the people asked to preserve material.

The note says the document is a draft for attorney review, not a notice ready to issue, and that a licensed attorney reviews, approves and issues it. It gives two reasons. Issuing a hold triggers preservation obligations the company will be judged on in any later spoliation argument (a claim that evidence was lost or destroyed), and the notice itself may be discoverable. It ends: "Do not distribute this draft unreviewed."